A Slack channel with no guests that belongs to one workspace only is the right place to request a Claude Tag pairing code. If an admin's request came back with a message mentioning guests, or saying the channel is shared across workspaces, the choice of channel is what needs to change. Move to a guest-free, single-workspace channel and repeat `@Claude connect` there.